Copies of an Anthropic Workspace's transcripts, along with Anthropic's safety findings about them (called cases), are not made under the `internal` setting, which is what a new workspace receives when Terraform specifies nothing. An existing workspace retains its current setting in that situation. To have the copies delivered to External Storage, choose `external` and give its `external_storage_id`; delivery begins after the attach takes effect. The argument is `inference_data_privacy.transcripts_storage` on `anthropic_beta_workspace` in the Anthropic Terraform provider.